Before a ticket sale for a music festival, the developer of the festival's FAQ chatbot has been guessing at the Claude API's ceiling by sending more and more traffic until errors appear. The guessing is unnecessary, because the ceiling is displayed.

The Claude Console (`platform.claude.com`) has a Rate limits page at `platform.claude.com/spending/rate-limits`. It shows the organization's usage tier, the level that defines its limits, together with the current limits. Limits are set at the organization level, so this page describes the whole organization rather than the chatbot alone.

One exception affects the tier label. On Claude Models on Google Cloud (Anthropic managed) and on Claude Platform on AWS, the page shows **Custom tier** for every organization, whatever its usage tier is. On those two platforms, the label does not reveal the real tier.